Every morning Kwame exports his team's gateway variables, including `ANTHROPIC_BASE_URL`, in his terminal before using Claude Code. Today he sent a task to another repository with `@<repo>` from agent view, the research-preview screen opened by `claude agents`, and the background session reports `No LLM gateway` with failing requests.

Since his gateway comes from terminal exports, he opens a terminal where those variables are exported, moves to the folder the message names, and runs the respawn command that the message gives:

```bash
cd <folder named in the message>
claude respawn <id>
```

One condition can still block this. The gateway reaches the session only when the supervisor, the service hosting background sessions, was itself started from a shell that exported the same gateway. If it wasn't, Kwame restarts the supervisor from the terminal where he ran the respawn command, then runs `claude respawn <id>` again.